**Q: I'm reading up on the Anthropic Ruby SDK and saw a mention of "Google-managed data controls." When did those show up, and what do they apply to?**

They were added in Anthropic Ruby SDK 2.14.0, released on 2026-11-24. The release added Google-managed data controls for two things: Google Cloud projects and user profiles.

Version 2.14.0 had one further feature, which was support for compliance review cases, notices and items. Both the data controls and the compliance review support were API additions, and anthropic-sdk-ruby 2.14.0 is the first version that includes them. A project on an earlier version has to upgrade to use either.